A garden-center chain needs one file by Friday: every plant SKU with its current price. The developer's plan is to chat with the agent, open the result, complain, and repeat.

When a Claude Managed Agents job yields one checkable deliverable, such as an artifact, a report, a PR or a dataset, the default way to kick off the session is an outcome. An outcome comes with a rubric, a list of success criteria, and the harness grades the work against it and iterates, replacing the manual loop.

Each criterion should be explicit and gradeable on its own. "A good report" gives the grader nothing to test, while "a CSV with a numeric `price` column per SKU" does. Having no rubric yet is no reason to skip the outcome: draft a starter from the job description and tune it.